`openssl x509 -req` signs the 90-day server certificate with the operator's CA in a manual deployment of the Anthropic Helm chart for MCP tunnels (version 2.1.0, research preview on Claude Platform). Extensions come from `data/tls.ext` through `-extfile`, which works on OpenSSL 1.1.x, whereas `-copy_extensions` exists only in OpenSSL 3.0+. `TUNNEL_DOMAIN` holds the tunnel's domain.

```bash
cat > data/tls.ext <<EOF
subjectAltName = DNS:${TUNNEL_DOMAIN},DNS:*.${TUNNEL_DOMAIN}
authorityKeyIdentifier = keyid,issuer
extendedKeyUsage = serverAuth
EOF

openssl req -newkey rsa:2048 -nodes \
  -keyout data/tls.key -out /tmp/server.csr \
  -subj "/CN=${TUNNEL_DOMAIN}"
openssl x509 -req -in /tmp/server.csr \
  -CA data/ca.crt -CAkey data/ca.key -CAcreateserial \
  -out data/tls.crt -days 90 \
  -extfile data/tls.ext
```